A shop schedule that looks authoritative but quietly breaks constraints is worse than no schedule at all. That is the stated reason why schedule optimisation is excluded from the `quote-build` skill in Anthropic's Claude for Manufacturing plugin. In the skill's view, an optimal shop schedule is a constraint-optimisation problem, and asking a language model to solve it yields a plausible-looking answer with hidden violations.